**Questions and answers: SAP CAP MCP Server**

*Which tools does the SAP CAP MCP Server provide?*

It provides two, according to its listing in the Claude marketplace on claude.com. They are called `search_model` and `search_docs`, and no others appear in the listing's tool list.

*What does CAP mean in the server's name?*

CAP is short for the SAP Cloud Application Programming Model. The server is aimed at the development of projects that use this model, and the listing calls that development "AI-assisted."

*What can be searched with it?*

Two kinds of material can be searched: CDS models and CAP documentation. The tool names follow the same split, since `search_model` carries the word "model" and `search_docs` carries the short form of "documentation."

*Who is the likely user?*

A developer working on an SAP Cloud Application Programming Model project fits the stated purpose. Someone in that position who wants AI assistance, and who needs to search CDS models or the CAP documentation along the way, matches both halves of the listing's description.

*Where is the listing, and how is the server added?*

The page sits among the plugins of the Claude marketplace, at https://claude.com/marketplace/plugins/sap-cap-mcp-server. It carries a link labeled "Add to Claude," which opens in a new tab.